**Q: Does Windows save a report file when an Office app dies or freezes? I'm digging into a problem with Claude for M365 and can't find one.**

Yes. Windows Error Reporting keeps a report for each crash or hang, and it sits in one of two folders, so check both.

For the signed-in user:

```text
%LOCALAPPDATA%\Microsoft\Windows\WER\ReportArchive
```

For the whole machine:

```text
C:\ProgramData\Microsoft\Windows\WER\ReportArchive
```

Use the time the user gave you to find the relevant report. In the order of records for a Claude for M365 investigation, these files come after Reliability Monitor and Event Viewer and before the Office Telemetry Log. They exist on Windows only.